**Q: Just installed the AI Governance Plugin from Anthropic's claude-for-legal repo. What do I run first, and what happens?**

Start the `ai-governance-legal` plugin with its cold-start interview:

```
/ai-governance-legal:cold-start-interview
```

The plugin interviews you to learn four things: whether you are an AI builder, a deployer or both; which regulations actually apply to you; what your use case red lines are; and what a good impact assessment looks like in your organization.

After the questions, it reads your seed documents, the existing materials you supply, such as your AI policy or a prior impact assessment. From those it learns your team's real positions and house style. The interview and the documents together become your practice profile.